Eduardo Vasquez designs interfaces in Figma and wants user-style feedback on a mockup, plus a record of earlier conversations that he can reread later.

The august connector for Claude, which lets teams interview digital twins of their users one-on-one, lists tools on both fronts. A digital twin is august's model of a real user, trained on the company's own data. The question and conversation tools include these three:

```
ask_question
get_interview_transcript
list_conversations
```

Two more tools relate to Figma:

```
ask_question_about_figma
get_figma_connection
```

Judging from the names, `ask_question` poses a question, `get_interview_transcript` retrieves the text of an interview, and `list_conversations` shows existing conversations. For his mockup, Eduardo would look at `ask_question_about_figma`, the Figma-specific question tool, alongside `get_figma_connection`, which concerns the link to Figma.